`claude-sonnet-4-20250514` is the model ID of Claude Sonnet 4, and `claude-opus-4-20250514` is the model ID of Claude Opus 4. A model ID is the string an application uses to call a given model on the Claude API. Anthropic announced the retirement of both IDs on June 15, 2026, and requests that use either one return an error.

```
claude-sonnet-4-20250514
claude-opus-4-20250514
```